**How much text a PDF citation quotes**

A developer designing highlights for a PDF viewer should expect each quoted span to be at least one full sentence long, and sometimes longer. If an answer depends on a figure mentioned halfway through a sentence, the whole sentence is cited, not just the few words holding the figure. If the support runs over consecutive sentences, they can arrive grouped in one citation. This follows from how the Claude API citations feature treats PDF documents on current Claude models such as `claude-sonnet-5-5`: the sentence is the smallest citable unit.